Suppose an application already talks to Amazon Bedrock through the Converse API or the InvokeModel API, and its team wants to add Claude Haiku 4.5. The model is available through both, so the team can keep using those APIs, provided that each request names the model with a Bedrock-style ID (`global.anthropic.claude-haiku-4-5-20251001-v1:0`). Both APIs belong to the Amazon Bedrock endpoint called `bedrock-runtime`, and Anthropic lists the platform as "Amazon Bedrock (bedrock-runtime)", separately from its plain "Amazon Bedrock" entry.